A live-captioning cleanup service sends requests to `claude-opus-4-7` with `speed: "fast"`, and they now come back as errors. The developer is puzzled, because a sibling service on Claude Opus 4.6 sends the same setting and still gets answers.

Fast mode, which `speed: "fast"` requests, was removed for Claude Opus 4.7 on July 24, 2026. The two models treat the setting differently. Claude Opus 4.6 falls back to standard speed, while Claude Opus 4.7 returns an error with no fallback.

Only fast mode was removed in that change, and Claude Opus 4.7 itself stayed available at standard speed, which means sending requests without `speed: "fast"`. A service that needs to keep fast mode has to migrate to Claude Opus 5 (`claude-opus-5`) or Claude Opus 4.8.